A developer inherits a customer-support platform with a live chat path and a background ticket-triage loop, both on Claude Fable 5.1. Some conversations fail partway through, and she is tempted to start patching the request builder right away.

The failures point to preserved thinking, the Claude API check that replayed `thinking` blocks match the system prompt, tools and messages that produced them. A migration for it begins by establishing three things: the scope, the quality bar and a baseline. Scope means the files named for the work, or otherwise every place that builds `system`, `tools` and `messages`, with chat and triage treated as separate traffic classes. She takes answers from the repository where it has them and asks the owners where it doesn't, including which edits are deliberate. All three go at the top of her report, and the baseline may be marked pending until it is measured later.